Finding the response deadline that applies in a particular jurisdiction, or getting a structured outline for a response letter to a state licensing board, is something Claude can do through a marketplace plugin. With the same plugin Claude can also search a library of educational guides and bring up curated resources. These abilities are claimed in the Claude marketplace listing for BoardWise, which cautions that "All responses are general educational information (not legal advice)."